A volunteer who keeps the website for a cycling club wrote a Claude Code plugin with a hook, a handler that runs automatically on an event. The hook fails because its script can't be located.

Anthropic's plugin-structure skill, in the plugin-dev plugin of the claude-plugins-official repository, handles this under path resolution errors. Every hardcoded path should be replaced with `${CLAUDE_PLUGIN_ROOT}`, the variable for paths inside a plugin, because plugins install in different locations:

```json
"command": "bash ${CLAUDE_PLUGIN_ROOT}/hooks/scripts/validate.sh"
```

Next, paths in the manifest, `plugin.json`, should be relative and start with `./`. The volunteer also checks that each referenced file really exists at the path given. To see what the variable holds, the skill suggests testing inside a hook script:

```bash
echo $CLAUDE_PLUGIN_ROOT
```